**Zoom SDK versions and support in the Zoom plugin's SDK Upgrade Guide**

Anthropic's knowledge-work-plugins repository on GitHub includes a partner-built Zoom plugin, a Claude plugin for planning, building and debugging Zoom integrations. One of its reference files, `skills/general/references/sdk-upgrade-guide.md`, is titled the SDK Upgrade Guide. It describes version policy and upgrade procedures for two Zoom products, the Meeting SDK and the Video SDK. Customer upgrades from older versions to the latest are handled by a companion file, `sdk-upgrade-workflow.md`, a version-by-version migration workflow based on the changelog and RSS.

The guide sorts Zoom SDK releases into three kinds. A major version may contain breaking changes. A minor version adds new features and stays backward compatible. A patch version contains bug fixes.

Support, as the guide describes it, depends on how old a version is. The latest version gets full support, and the previous major version gets security fixes only. Older versions get no support, and upgrading them is recommended.

Before any upgrade, the guide says to always check the official Zoom changelog at https://developers.zoom.us/changelog/. The changelog lists the latest SDK versions with their release dates, breaking changes and deprecations, new features and improvements, and bug fixes and security patches. Because Zoom occasionally restructures its documentation, the guide adds a note for LLMs and agents: when the changelog URLs return 404 or have moved, they should search the web for "zoom developer changelog" or "zoom sdk changelog" to find the current location.